**Which secrets reach a channel server unmasked**

A private-key block, or any other secret spanning whitespace, arrives in the clear when Claude Code relays a tool approval prompt to a channel's MCP server. So does a secret with no recognizable prefix. Credential masking, present in v2.1.234 or later, catches provider tokens that Claude Code can recognize, with personal access tokens and API keys as examples. It works on both `input_preview` and `description`, and each matched token shows up as `[REDACTED]`. This applies to permission relay in channels, which are a research preview feature.